A cautious release manager asks what she would lose if a trial conversion of a helper agent went badly. Would the helper's instructions need rewriting, and is the earlier path gone for good?

When the support-desk example in anthropics/single-agent-loop-kit turned `diagnostics` into the `diagnose_device` tool in its v1 change, the subagent's own prompt, `app/prompts/diagnostics.md`, was not touched. The edits went into the orchestrator, the subagent runner, the router's prompt and a new test file. The older delegate route, in which the router handed work to diagnostics as a specialist, still worked in code, and it remained intact on `main`. The new behavior sat on the branch `as-tool-diagnostics`.